**Why a line says another process wants to know when a session is idle**

If a Claude Code session tells you that another process asked to hear when it is next idle, one of your other sessions on the same machine is watching it. That other session later gets a line carrying the watched session's name, possibly with the finish time of its turn and a one-line status. Should the asking session have nothing running at that point, the arrival begins a fresh turn there. These lines come from the idle notice in cross-session messaging, available with v2.1.236 or later on each side.